An engineering manager has approved a weekly docs-freshness sweep on the condition that its cost and review behavior do not shift without someone deciding so. The developer's script never says which Claude model to use.

That gap matters in the Claude Agent SDK. When `ClaudeAgentOptions` has no `model` value, the SDK uses the environment's default model, and that default can change over time. Setting `model` pins the job to a named model, which keeps a scheduled job's cost and review behavior where the team set them until the team chooses to change them.

The Claude Cookbook scheduled repository reviewer pins `claude-sonnet-5` in Python:

```python
MODEL = "claude-sonnet-5"

options = ClaudeAgentOptions(model=MODEL)
```

With the pin in place, moving the sweep to a different model becomes an edit to one constant that the manager can review.